**Adding and looking up plugin versions from Rust**

To add a new version to an organization's plugin, the Anthropic Rust SDK posts to `/v1/organizations/plugins/{plugin_id}/versions`. A `GET` on that same path lists the versions as `Page<BetaPluginVersion>`, and appending `/{version}` fetches a single one. Adding and fetching both produce a `BetaPluginVersion`. The three operations are `create(VersionCreateParams)`, `list(VersionListParams)` and `retrieve(VersionRetrieveParams)`, all found on the beta resource `client.beta().organization().plugins().versions()`.

```rust
// params: VersionRetrieveParams; returns BetaPluginVersion
client.beta().organization().plugins().versions().retrieve(params).await
```